**When an open page isn't visible to Claude**

A page is open in the browser, yet Claude doesn't see it. If the site is heavy on JavaScript, it may simply need a little time to load completely. Otherwise the user should look at whether Claude has been given permission for that site, whether the extension is turned on, and whether a page refresh clears things up. These are the troubleshooting steps for webpage visibility in Claude in Chrome.